Which part of a Claude API task consumes the most time, and how do you know? A good profile answers both questions. It points to the dominant contributor and shows what supports the claim, such as logged timestamps or what the code reveals. Where no timing exists, the writer does not invent a number of seconds and ranks the change as largest, medium or small. The dominant contributor identified this way is the largest term of the latency equation.